Growth has stalled at a flashcard-study startup. Few new people discover the product, many abandon the registration form, and students complain that the startup's connector in Claude and its website feel like separate services.

Adding Claude as a sign-in option, through the beta feature Sign in with Claude, addresses each complaint:

- **New users:** people sign up from inside Claude when they add a connector that has a Verified listing, so the startup's connector needs that listing.
- **Less drop-off:** a new student registers with a Claude account and does not have to create a separate login.
- **One login:** the same account works from the connector and from the app or website.

Because this is prerelease software, endpoints, parameters, and behavior can change, and it might not be suitable for production use.